**What if a fallback model errors out during a stream?**

*New to this, so bear with me. I listed three backup models for refusals in my Claude SDK client. If the request to the first backup fails while streaming, does the whole thing stop?*

No, it moves on. On streaming requests, the client-side refusal fallback middleware (beta) skips a fallback request that fails and tries the next entry in your list. The credit token, which can come with a refusal and is sent with the retry, moves to that next entry too. If every entry fails, your code gets the refusal, so it should still handle `stop_reason: "refusal"`. This describes streaming in the Python, TypeScript, C#, Go, Java, PHP, and Ruby SDKs. Without streaming, the handling of a failed retry differs by SDK.